**Turning a vague validation step into a usable one**

A skill instruction that merely tells Claude to "Validate the data before proceeding." gives no command and no fixes, and Anthropic marks it as bad. The improved wording names the command to run, `python scripts/validate.py --input {filename}`, and explains what to do on failure: add any missing required fields to the CSV, and use YYYY-MM-DD when date formats are invalid. This pair is how "The Complete Guide to Building Skills for Claude" demonstrates its practice of being specific and actionable.